`task.add_done_callback(inflight.discard)` removes a finished task from the `inflight` set in Anthropic's sample Python webhook handler for self-hosted Claude Managed Agents workers (beta). It is the third line of a four-line pattern:

```python
task = asyncio.create_task(run_queued_work())
inflight.add(task)
task.add_done_callback(inflight.discard)
await asyncio.shield(task)
```

Here `run_queued_work()` drains the work queue. The shield keeps a dropped or timed-out webhook delivery from canceling the work item, and the set gives the handler's `shutdown()` function the tasks it is responsible for canceling.